**If the computer toolset's zoom tool captures a small area, is the crop enlarged so small text can be read? That's my understanding, but I want to check.**

Yes, that's right. In the Claude API's beta Messages reference, the `zoom` tool of the computer toolset takes a screenshot of a rectangular region, and the crop does not stay at its original small size. The description of `BetaComputerZoomInput`, the tool's input type, puts it this way: "The crop is scaled up to fill the image budget so fine details become legible." The enlargement is part of what the tool does, and its stated purpose is making fine detail readable.